Organizing a panel on remote Model Context Protocol (MCP) deployments, Fatima wants to invite whoever leads the community's work on transports. Her notes from different people disagree about whether there is one lead or two.

The relevant body is the MCP Transports Working Group, which evolves MCP transport bindings. The changelog of its charter has an entry dated 2026-11-06, which recorded that the group's roster listed Shaun Smith and Kurtis Van Gent as WG Leads. That entry linked to https://github.com/modelcontextprotocol/transports-wg/pull/71. WG Leads, short for Working Group Leads, decide autonomously on meeting logistics, scheduling and proposal prioritization within the group. Fatima writes down both names with the 2026-11-06 date and finds them on GitHub as `evalstate` (Shaun Smith) and `kurtisvg` (Kurtis Van Gent).